**Q: New to this. Once I've given Claude my tools through the Claude API, it runs my functions by itself across all the turns, right?**

No. In multi-turn tool use with the Claude API, Claude only asks for your function to be run, and your server does the running. The request arrives as a ToolUse block, a part of Claude's message saying which tool it wants. Your server calls the matching function and replies with a ToolResult block that carries the output. If Claude asks for `get_current_datetime`, for example, your code executes it and passes back the date. The same exchange happens again for every further tool Claude requests while answering the question.